A theater's lighting-cue assistant hides Claude's reasoning from stage managers. Seeing blank reasoning text in the logs, the developer counts each case as "censored" and fills the blank with a note such as "director prefers warm tones," hoping to steer the next turn. The notes have no effect.

Two mistakes overlap here. First, the Claude API treats blank and redacted as different things. With `display: "omitted"`, the response has an ordinary `thinking` block whose text is an empty string. A `redacted_thinking` block is its own type, with encrypted data and no text, and it can appear when part of the reasoning is redacted for safety. The "censored" counter should look only at that type.

Second, the API ignores text added to an empty thinking block. The director's preference belongs in a `user` message, and both kinds of block go back exactly as received.